Control of Claude Tag read-only mode, the setting that refuses most hand-made Claude Tag changes in claude.ai and Slack, lives entirely in claude.ai. An organization owner enables it, checks it and disables it on the **Advanced** tab of Claude Tag's **Slack** page, at https://claude.ai/admin-settings/claude-tag/channels/slack?scopeTab=advanced. The Claude Tag API, a beta limited to Claude Enterprise organizations, has no endpoint that reports whether the mode is on and none that changes it.